**Q: I've always read 503 as "nothing happened, server was busy." Does that apply to `503 registration_pending` on a plugin version upload?**

No. When `POST /v1/organizations/plugins/{plugin_id}/versions` in the Claude Enterprise Plugins API returns `503 registration_pending`, the version was stored. The part that did not complete is its registration. A handler that logs this response as "upload not saved" records the wrong state.

Give this error its own branch, apart from other server errors, because the two cases tell you different things. With `registration_pending`, you know the version was stored. After any other `5xx` from this endpoint, the version might have been stored, and you have to find out whether it was. That check needs the plugin's `latest_version_id` as it stood before the upload, so record it before each upload.